**Q: Full list of skills the Zoom plugin's example router knows about?**

There are 22. The example `zoom-general` router in the partner-built Zoom plugin (in Anthropic's knowledge-work-plugins repository) names them in a TypeScript union called `SkillId`, which is the type used for both the primary skill and the chained skills in a routing decision. Most identifiers start with `zoom-`, while five do not: `contact-center`, `virtual-agent`, `phone`, `rivet-sdk` and `probe-sdk`. One, `zoom-mcp/whiteboard`, contains a slash.

```ts
export type SkillId =
 | 'zoom-general'
 | 'zoom-rest-api'
 | 'zoom-mcp'
 | 'zoom-mcp/whiteboard'
 | 'zoom-webhooks'
 | 'zoom-websockets'
 | 'zoom-meeting-sdk'
 | 'zoom-meeting-sdk-web'
 | 'zoom-meeting-sdk-web-component-view'
 | 'zoom-video-sdk'
 | 'zoom-video-sdk-web'
 | 'zoom-apps-sdk'
 | 'zoom-rtms'
 | 'zoom-team-chat'
 | 'contact-center'
 | 'virtual-agent'
 | 'phone'
 | 'rivet-sdk'
 | 'probe-sdk'
 | 'zoom-ui-toolkit'
 | 'zoom-cobrowse-sdk'
 | 'zoom-oauth';
```